Rafael, a platform engineer, wants to run Anthropic's example of a fraud-review agent backed by MongoDB Atlas, but his laptop has no API key. He signs in through the `ant` CLI's workload-identity federation and expects setup to stop him.

It won't. The Claude Cookbook notebook for MongoDB Atlas and Claude Managed Agents (published June 22, 2026, in Python) treats Anthropic authentication as a soft check. `ANTHROPIC_API_KEY`, `ANTHROPIC_AUTH_TOKEN` and `ANTHROPIC_PROFILE` all work, and a profile can come from the `ant` CLI's federation. When none of the three is set, the notebook prints a warning and continues, relying on the SDK or the `ant` CLI to resolve credentials for this call:

```python
from anthropic import Anthropic

client = Anthropic()
```

The database setting is different. `MONGO_URI`, the Atlas SRV connection string, is required, so Rafael adds it to his `.env` file.